**`eval_metadata.json` in skill-creator**

`eval_metadata.json` is a file that the skill-creator skill (anthropics/claude-plugins-official) has Claude write for each test case, or eval. It contains `eval_id`, `eval_name`, `prompt` and `assertions`, and the assertions can be empty at first:

```json
{
  "eval_id": 0,
  "eval_name": "descriptive-name-here",
  "prompt": "The user's task prompt",
  "assertions": []
}
```

Each eval gets a descriptive name based on what it tests, and the directory takes that name too. If an iteration uses new or modified eval prompts, the file must be created for each new eval directory, because it cannot be assumed to carry over from previous iterations.